**Q: In the Ruby MCP weather example, what happens inside `get_alerts` if I send lowercase "ny", or if the weather service is down?**

Lowercase works, because the tool upcases the code before calling the National Weather Service (NWS) API:

```ruby
NWS_API_BASE = "https://api.weather.gov"

state_code = state.upcase
data = make_nws_request("#{NWS_API_BASE}/alerts/active/area/#{state_code}")
return error_response("Unable to fetch alerts for #{state_code}.") unless data.is_a?(Hash) && data["features"]
```

`make_nws_request` is the example's helper that returns parsed JSON, or `nil` when the request fails. Anything other than a Hash with a `features` key produces "Unable to fetch alerts for NY." through this helper:

```ruby
def error_response(text)
  MCP::Tool::Response.new([{ type: "text", text: text }], error: true)
end
```

The Model Context Protocol (MCP) client receives a tool result marked as an error, so the model can see what went wrong.